A Skills API response that arrives in the old beta shape points to something the client sent. Claude's Skills API has left beta and needs no beta header, yet it still accepts requests that carry the header from its beta period and answers them in the beta format. That header is `skills-2025-10-02`. A request succeeding is therefore no proof that the header has been removed from the client.